**Should the brewery's app retry that 400?**

A craft brewery's planning agent asks a slow cellar system for tank readings. One reading finally comes back, the app submits it, and the response is 400. The retry loop keeps failing.

The call came from a thread of a workflow run in Claude Managed Agents (beta), where an agent-written program runs other agents in threads that the server later archives. On a 400 for a tool result, the app looks up the call's thread, named by the event's `session_thread_id`, in the session's thread list. A status of `terminated` means the result arrived too late and should be dropped. In the Python SDK the refusal surfaces as `anthropic.BadRequestError`.

Tool confirmations behave differently. One that comes too late returns 200, which doesn't show that the tool ran, so the app shouldn't log "valve check done" from that status code.